**Comparing candidate entries for `upstream.allowed_ips`**

How wide should the upstream allowlist of an MCP tunnel proxy be? On Claude Platform, where MCP tunnels are in research preview, the proxy limits the addresses it dials as a defense against server-side request forgery (SSRF). With no `upstream.allowed_ips` configured, the limit is the RFC1918 private space, and upstream MCP servers are reached over IPv4 only. The table rates the entries a reviewer is likely to meet.

| Entry | Dialed by default? | When to list it |
| --- | --- | --- |
| `10.0.0.0/8`, `172.16.0.0/12`, `192.168.0.0/16` | Yes | Whenever the list is set and upstream servers use these ranges |
| Narrowest CIDR covering a legitimate upstream outside RFC1918 | No | When that server must be reachable |
| A Kubernetes cluster's Service CIDR outside RFC1918 | No | After confirming that the cluster allocates outside the private ranges |
| `127.0.0.0/8` (loopback) | No | Local testing only |
| `0.0.0.0/0` | No | Avoid outside local testing |

The last row carries the largest risk: `0.0.0.0/0` turns SSRF protection off completely. For a legitimate server with a non-private address, the right entry is the tightest CIDR block that contains it.

The Kubernetes row arises because some managed distributions place Services outside RFC1918. One command reveals whether a cluster does so:

```bash
kubectl get svc kubernetes -n default -o jsonpath='{.spec.clusterIP}'
```

A result inside the three private ranges calls for no extra entry on this account. A result outside them means the cluster's Service CIDR should be looked up and added.